# Worked example: handling the three `Agent` tool outputs in Python

An application on the Python Agent SDK needs a one-line summary of each result from Claude Code's `Agent` tool, the built-in tool that launches another agent. The SDK exports no types for built-in tool inputs or outputs. The output is the value found in `UserMessage.tool_use_result`, with keys spelled exactly as Claude Code emits them, such as `agentId`. Keys marked optional or "present when" are omitted when they don't apply, so `.get()` is the safe way to read them.

The `status` key tells the three shapes apart:

```python
def summarize(result: dict) -> str:
    status = result["status"]
    if status == "completed":
        text = " ".join(block["text"] for block in result["content"])
        return f"{result['agentId']} took {result['totalDurationMs']} ms: {text}"
    if status == "async_launched":
        readable = result.get("canReadOutputFile")
        return f"{result['agentId']} in background: {result['outputFile']} ({readable})"
    if status == "remote_launched":
        return f"{result['taskId']} at {result['sessionUrl']}"
    return status
```

**`"completed"`** is a finished task. Besides the text blocks in `content`, which may carry `citations`, it has `agentType`, `prompt`, `resolvedModel`, `modelsUsed`, `totalToolUseCount`, `usage` and `toolStats`. Its `totalTokens` covers the final API request only.

**`"async_launched"`** is a background task. It also holds `isAsync`, `description`, `prompt`, `resolvedModel` and `modelsUsed`. Here `outputFile` points to the task output file.

**`"remote_launched"`** is a task dispatched to a cloud session. Its identifier is `taskId`, `sessionUrl` links to the session, and `outputFile` is where the agent's output is written. `description` and `prompt` complete the shape.

`resolvedModel` on a completed result requires Claude Code v2.1.174 or later. `modelsUsed`, along with the backgrounding-time `resolvedModel`, requires v2.1.212 or later.